**After selecting Create: first sync or an app error**

An Owner adding a github.com plugin marketplace to a claude.ai organization can see one of two results on selecting **Create**. If a message says **The Claude GitHub App is not installed on** the repository, the app needs to be given access to that repository on GitHub before another attempt. Otherwise the new marketplace's page appears, and while its first sync is still running, **Syncing...** is displayed in the **Last synced** field.